**I left Bash out of `allowed_tools`, so why can Claude still use it?**

*I assumed that option was a whitelist. I put only Write and Edit in it with the Python Agent SDK.*

It isn't a whitelist. In `ClaudeAgentOptions`, `allowed_tools` (`list[str]`, default `[]`) names tools to auto-approve, apart from calls that still need approval. Claude can still call the session's other tools. Blocking is the job of `disallowed_tools`:

```python
from claude_agent_sdk import ClaudeAgentOptions

options = ClaudeAgentOptions(
    allowed_tools=["Write", "Edit"],  # auto-approved
    disallowed_tools=["Bash"],        # denied
)
```

The list has one side effect: if you name one of the task-tracking tools in `allowed_tools`, Claude Code also opts the session in to them.